`<skill-path>` segments follow different validity rules depending on position under SEP-2640, the MCP Skills Extension created on 2026-04-23. `<skill-path>` is the part of `skill://<skill-path>/<file-path>` that locates a skill's directory. The final segment is the skill `name` and MUST satisfy the naming rules of the Agent Skills specification. The first segment SHOULD be a valid `reg-name` per RFC 3986, since it occupies the URI's authority component. Any other prefix segments SHOULD be valid URI path segments, and no further constraints are imposed on them.